An engineer at a travel booking site restores the agent database from a backup on Kubernetes. The servers report ready, yet `helm upgrade` fails, which seems contradictory.

With self-hosted Claude Managed Agents, ready servers aren't the last step. After they start, a Job compares each environment's key with the database. If a key was created after the backup was taken, the restored database doesn't contain it, so the Job fails even though the servers are up.

The thing to check is whether an environment key needs replacing. The engineer reruns `helm upgrade` and, while it waits, reads the log of the Job named `$server-environment-<environment-name>`, where `$server` is the name of the server's Deployment. A line saying `Secret {namespace}/{name} records key {key}` confirms it. Deleting that Secret and running `helm upgrade` again creates a new key.